Someone who would rather talk than type a message to Claude on a phone can do so in Claude for iOS or Claude for Android. The spoken prompt takes the place of a typed one: the user talks, the words become text, and Claude receives a written message. This speak-instead-of-type capability is called dictation, and languages other than English are supported in beta.